A plugin that vanished weeks ago still appears on the dashboard of a public library system, whose sync job touches only records with a newer modification time. In the Plugins API for Claude Enterprise organizations, `updated_at` normally reveals new content or a new served version, but it can miss three changes:

- A change to `content_scan` alone, such as a verdict that arrives later, does not move it.
- A waiting version, stored but not yet served, moves it on becoming the served version and not necessarily on being stored. Comparing `latest_version_id` with the previous run's value catches this.
- A plugin removed by a Git synchronization or an account deletion disappears without an event. Only its absence from the full list shows that it is gone.

The job should page through `GET /v1/organizations/plugins?limit=100` until `next_page` is `null` on every run, using an Enterprise Admin API key with `read:plugins`.